A translation service built on the Claude API has handled manuals and contracts so far. A clinic network asks it to translate patient care instructions, but the admin finds no health-data option anywhere in the settings.

The cause is an earlier decision. To get Enterprise Frontier Safeguards (EFS), a data handling arrangement whose zero data retention offering (EFS ZDR) is in beta, the company confirmed that this organization doesn't process protected health information (PHI). Anthropic recorded that confirmation. The organization can no longer turn on HIPAA readiness by either the self-serve or the negotiated route, and the Claude Console hides its **HIPAA compliance** card.

The clinic work belongs in a separate organization. Routing it through the current setup is not an option: EFS is not a HIPAA-eligible service and isn't covered under the Business Associate Agreement (BAA), so PHI must never go to a workspace that uses EFS.